A pure code read is a Claude API cost profile drawn entirely from the code that builds requests, with no usage and cost reports, no app-side `usage` logs and no bill total behind it. Levers, the candidate cost-cutting changes, can still be put in order from such a profile. Each one is marked "largest / medium / small" or assigned an order-of-magnitude band. Specific savings figures are left out of the report at this level of evidence.